A structural biologist moves to a different machine, starts one of the sped-up design tools, and watches it quit at once with a short message. In a Binder Gauntlet run (the binder-design skill in anthropics/life-sciences), a tool from the accelerated release may print `NOT ACTIVE` and exit with code 3. According to the guide, this means the kit's mode cannot start on that machine. A kit never falls back to the unmodified tool silently.

He reads the reason on the `NOT ACTIVE` line first. Most kits also have a dry run that shows what would start on the machine:

```bash
bash run.sh check
```

Two routes follow. He can fix whatever the line names, or he can choose another mode. If he changes mode, the guide says to use it for the controls too, meaning the known binders and non-binders that go through the same screen as the designs.